**Before I touch the Claude Console, is there a preflight test that Anthropic will be able to get our SWA signing keys?**

Yes. For Workload Identity Federation with Idira Secure Workload Access (SWA), request the trust domain's OpenID Connect (OIDC) discovery document from outside your network, with no credentials. Its address is the trust domain's `oidc_discovery_url` value, for example:

```bash
curl -sS "https://acme.secretsmgr.cyberark.cloud/api/swa/trust-domains/prod.example.com/.well-known/openid-configuration"
```

Then make two checks:

1. The `issuer` field in the response must match your issuer URL exactly. The issuer URL is the discovery URL without `/.well-known/openid-configuration`.
2. Request the URL given in `jwks_uri` and confirm that `keys` isn't empty.

Together these confirm that Anthropic can fetch the trust domain's public keys. If either request fails, sort out issuer reachability first.